An application that sends text together with images, needs a 1M-token context window and expects text back fits the specifications of Claude Opus 5.6. One synchronous Messages API response from this model can reach 128K tokens, and comparative latency sits at Moderate. The two cutoff dates, one for reliable knowledge and one for training data, both land on October 2026 for `claude-opus-5-6`.